**`server.resources.limits.memory` as the alternative to a 6 GiB allowance**

`server.resources.limits.memory` is a Kubernetes chart value for self-hosted Claude Managed Agents, placed outside `server.config`. It matters when a quota or policy caps memory, because each 0.20.0 server needs 6 GiB allowed or it doesn't start. Setting the value to `4Gi` is the alternative, and it keeps the old limits on both memory and session size:

```yaml
server:
  resources:
    limits:
      memory: 4Gi
```